RFC 8414 Section 3.3 covers validation of authorization server metadata, and SEP-2468, the Model Context Protocol (MCP) proposal created 2026-03-25, comes with a requirement that clients perform this validation. The requirement is not new, because it restates a MUST that already exists in the RFC. The proposal warns that MCP clients which were not enforcing it before may surface latent issuer misconfigurations when they upgrade.